**How to connect Claude Code GitHub Actions to Amazon Bedrock**

These steps let the Claude Code GitHub Action call Claude through your AWS account, using the OpenID Connect (OIDC) token that GitHub issues to the workflow.

1. **Confirm model access.** Amazon Bedrock must have access granted to Claude models. If you plan to use a cross-region inference profile, such as a `us.` model ID, get access granted in every region of that profile's region group.
2. **Add the identity provider.** In AWS, add a GitHub OIDC identity provider. Its provider URL is `https://token.actions.githubusercontent.com` and its audience is `sts.amazonaws.com`.
3. **Create the role.** Make an IAM role that is trusted by that provider as a web identity.
4. **Attach the scoped invocation policy.** It grants these four Bedrock actions, along with two `aws-marketplace` subscription actions:
   - `bedrock:InvokeModel`
   - `bedrock:InvokeModelWithResponseStream`
   - `bedrock:ListInferenceProfiles`
   - `bedrock:GetInferenceProfile`
5. **Restrict the trust policy.** Add a subject condition that limits the role to your repository, such as `repo:your-org/your-repo:*`.
6. **Save the ARN.** Add the role's ARN as a repository secret named `AWS_ROLE_TO_ASSUME`.
7. **Select Bedrock in the workflow.** In the `anthropics/claude-code-action` step, set the provider input in the `with:` block:

```yaml
with:
  use_bedrock: "true"
```

The workflow file also needs the `id-token: write` permission, which GitHub requires before it issues the OIDC token that AWS exchanges for credentials.